Claude Tag setup for an IT help channel has two parts. First, connect the IT knowledge base and the ticket queue to the channel. Second, give Claude Tag the job as a standing responsibility, meaning an ongoing assignment that covers later requests in the channel. Claude Tag is the Anthropic product that adds @Claude to a channel. The knowledge base supplies its policy answers, and the ticket queue is where it files requests that need the owner.